Ninety seconds, not the 60 used for runners, is the sample staleness limit for a Claude Code self-hosted orchestrator, which starts runners as sessions queue. The extra time exists because its poll loop waits while hooks execute; the limit should sit above `--hook-timeout` plus a margin, about 90 seconds at defaults.

```
claude_code_self_hosted_orchestrator_last_poll_age_seconds > 90
```

Prometheus evaluates this with `for: 2m` and severity `warning` in the sample alert named `ClaudeOrchestratorPollStale`. Team and Enterprise plans have self-hosted environments in public beta.